Priya writes release tooling for a small game studio and has built a Claude Code slash command that she wants only people to start. She asks whether one line in the file can stop it from being triggered programmatically.

That line goes in the frontmatter, the optional YAML block between `---` lines at the top of a command file. The frontmatter reference in the plugin-dev plugin's command-development skill describes a field called `disable-model-invocation`. It is a Boolean, it is not required, and its default is false. Its purpose is to prevent the SlashCommand tool, through which Claude can invoke commands programmatically, from invoking this command.

Because the default is false, Priya has to turn the field on explicitly:

```yaml
disable-model-invocation: true
```

Commands where she omits the field keep the default value of false.